**Q: Hi! Our team talks to Claude in Slack all day through Claude Tag. Is there some way to speed it up for just one thread?**

There is. The Claude Code 2.1.290 changelog added fast mode to Claude Tag in Slack. Mention Claude with `!fast` and that thread switches to fast mode. If needed, the switch also moves the thread to Opus.

You can tell that the mode is active because Claude's replies show (fast) while it is on. When you want to return, mention Claude with `!fast off` and the thread switches back.